**Answering Claude's request to display an app**

After you prompt Claude to use a connected MCP server that has interactive UI (an MCP App), Claude might ask permission before it shows the app in the conversation. How much you trust the server decides the answer. For a server you are only trying out in Claude Desktop, you can click **Allow once**. When it is a server you trust, you can click **Always allow** instead.